A file that Claude reads early in a Claude Code session, or a command's output, is sent to the model again with each subsequent turn until the session ends. Caching keeps each repeat inexpensive, yet the cost is above zero and the material takes up context the model must think around. From this follows a three-part view of session cost: the number of tokens in the context, the number of turns they remain, and the number of contexts running at once. That summary comes from Lydia Hallie's "Maximizing the value of your Claude Code sessions."